So that delivery estimates make sense, a furniture shop's chatbot on Claude Mythos 5.2 writes the day's date into the help text of its order tool. Three servers also build the tool list in three different orders. The `prefix_diff.py` script, run over captured requests, flags only one of these:

```text
tools: lookup_order description changed at char 23: "...order by id." -> "...order by id. Today is 2026-09-02."
```

Under preserved thinking, the Claude API checks that a replayed `thinking` block still has the `system` prompt, `tools` and messages that its `signature` recorded. Tools are matched by name as a set, so array order is harmless, and so is a tool field left at its default. A description is compared, and appending "Today is 2026-09-02." to `lookup_order` is a mismatch. The servers can keep their orders, but the description must stay fixed for the whole conversation.